# Seeing Cowork activity in the security team's own tools

A security analyst at a software company, Yusuf, watches most of the company's systems from one dashboard, but Claude Cowork activity is missing from it. To learn which files Claude opened or which actions someone approved, he has to message employees. The company has a Team plan with Chat and Cowork as separate options.

OpenTelemetry streaming closes that gap. On Team and Enterprise plans, owners can stream Cowork events to SIEM (security information and event management) and observability tools through OpenTelemetry. This gives security teams visibility into tool calls, file access, human approval decisions, and more. Because the capability belongs to owners, Yusuf should ask the plan's owner to set up the stream.

One limit applies: OpenTelemetry streaming doesn't replace audit logging for compliance purposes.